`MS-LS2-3`, `3-LS1-1` and `HS-PS1-1` are examples of NGSS (Next Generation Science Standards) Performance Expectations, the kind of code that identifies a science standard when Claude looks one up in the Learning Commons Knowledge Graph. The lookup uses `find_standard_statement` with this argument:

```
academicSubject="Science"
```

The statement that results goes into Section 1 of the lesson plan unchanged. Anthropic's `k12-lesson-plan-creation` skill, in the k12-teacher-skills repository, prescribes this step.